# Worked example: a below-level ELA worksheet

Suppose a teacher asks for an informational-reading lesson to be tiered with Anthropic's `k12-lesson-differentiation` skill. This example follows the skill's English language arts (ELA) rules through the below-level student material. An embedded scaffold is a support printed on the task itself.

**Task 1 (scaffolded, up to 2).** The primary scaffold is chosen first, and for informational comprehension it is a main idea + evidence organizer. A sentence support such as "The author uses ______ to show ______." may join it, because a linguistic frame is a different mode from a visual organizer. A second chart demanding the same mental work as the organizer would be dropped.

**Task 2 (guided, up to 1).** One support remains, for instance the organizer alone.

**Task 3 (independent, 0).** Nothing is embedded here or on any later task, which completes the true fade of 2 → 1 → 0 in rule R7. Rule R6 keeps the removal silent, so the page carries no remark like "(No organizer this time)" or "Try it without the frame."

**Exit ticket (mastery check, 0–1).** A tiered exit ticket also counts as the formative check that rule R5 requires, meaning a concrete mid-lesson or end-of-lesson prompt to gauge readiness. It appears in the teacher plan and in the per-level student materials. Writing "monitor students" would not qualify.

**Closing prompt.** The material ends with one open-ended or reflective prompt, for example "What do you think the author's main purpose was? Use evidence from the text." This prompt is required on all three tiers and is stored as `shared.reflect_prompt`. The teacher plan names it in each tier's **Worksheet tasks** line, since R5 counts a printed task that the plan never mentions as a failure.